Dmitri maintains three clones of the same service so he can work on several branches at once. The repository's `.claude/settings.json` switches on a Claude Code plugin, which works in one clone and is absent from the other two.

By default, a plugin enabled only in project settings has to be installed before Claude Code loads it at session start, and a project-scope install must be repeated in each clone. In a shell from each project directory, Dmitri runs the following, filling in the plugin's key from the `enabledPlugins` setting:

```shell
claude plugin install <name>@<marketplace> --scope project
```

To cover all his projects with one install, he can use user scope:

```shell
claude plugin install <name>@<marketplace> --scope user
```

Either way, he then runs `/reload-plugins` in the open session or starts a new one. The plugin's marketplace must be added to his machine before the install.